**`group_by` keeps separate counts for tags and dimensions**

`group_by` (curl: `group_by[]`; java, php: `groupBy`; csharp, go: `GroupBy`) is subject to a limit of five tags and a limit of five dimensions in Claude Platform's Usage and Cost Analytics API, in beta with the header `analytics-usage-cost-2026-08-24`. Project tags and chat and session tags (`tags.claude_apps[<key>]`) both count toward the five tags. Neither kind counts toward the five dimensions, while `claude_project_id` does. When a chat and session tag is grouped with any other tag, the longest range is 3 days.